A Claude Code plugin can carry its own MCP server code, shared libraries and per-environment settings beside its commands and agents. In one sample, server code is bundled under `servers/`, common modules under `lib/core/`, `lib/integrations/` and `lib/utils/`, JSON settings for each environment under `config/environments/`, and YAML templates under `config/templates/`. The sample is enterprise-devops, shown in the advanced example of plugin-dev's plugin-structure skill in Anthropic's anthropics/claude-plugins-official repository.